Whether a `-p` run is paid for by a plan's included Claude Platform balance depends partly on what launched it. A `claude -p` command you run yourself with an API key from your linked Claude Console organization qualifies. One started by the Claude Code GitHub Action, an IDE extension, or the Claude desktop app is treated as Claude Code usage, which puts it beyond the monthly API credits for Max, Ultra, and Team plans.